# Reading an `allowedPluginMarketplaces` array: what users of Claude Desktop on 3P end up with

An administrator who manages Claude Desktop on 3P through MDM or a bootstrap server lists plugin marketplaces, which are `marketplace.json` catalogs of Claude plugins, in an array. Consider this value of `allowedPluginMarketplaces`:

```json
[
  {
    "source": "github",
    "repo": "acme-corp/claude-plugins",
    "ref": "a1b2c3d4e5f6a7b8c9d0e1f2a3b4c5d6e7f8a9b0",
    "credentialKind": "userGit",
    "installationPreference": "auto_install"
  },
  {
    "source": "url",
    "url": "https://plugins.acme.example.com/claude/marketplace.json",
    "credentialKind": "inferenceCredential",
    "installationPreference": "available"
  }
]
```

The array defines two marketplaces, one on GitHub and one served over HTTPS. The GitHub entry asks for automatic installation. The HTTPS entry leaves the choice to users, and since `"available"` is the default, it would behave the same without that line.

On a user's device, each marketplace shows up as a separate section of the **Plugins** page, carrying the label **Managed by your organization**. If the user had added a marketplace whose `repo`, `url`, or `name` is the same as a managed one's, the managed marketplace replaces it. A user's own copy of `https://plugins.acme.example.com/claude/marketplace.json` would therefore give way to the second entry.

Neither entry checks the catalog's name. The `expectedName` field adds that check:

```json
{
  "source": "url",
  "url": "https://plugins.acme.example.com/claude/marketplace.json",
  "expectedName": "acme-internal",
  "credentialKind": "inferenceCredential",
  "installationPreference": "available"
}
```

With this field set, the fetch is rejected whenever the `name` inside `marketplace.json` is anything other than exactly `acme-internal`. A marketplace that someone renames then can't silently take the place of another.